A developer reviewing a Claude Messages API request that should build a spreadsheet with the pre-built Excel Skill has two things to confirm. The first is that the Skill's `type` and `skill_id` are listed in `container.skills`. The second is that the request provides the container where the Skill will run. Agent Skills, the packaged instructions and resources that extend Claude, get that container from one component, which the request must include: the code execution tool.